List filters in the Usage and Cost Analytics API (beta) narrow the results to chosen values of a dimension. Most of the dimensions available for grouping have a matching one, such as `models[]` for `model` and `api_key_ids[]` for `api_key_id`. A filter works whether or not the request also groups. A model name with a typo in `models[]` simply matches nothing, and the API returns no error for it.